**Q: My MessageDisplay hook in Claude Code exits early whenever `delta` is empty. Now it sometimes never notices that a message ended. Why?**

The early exit is throwing away the last batch. A MessageDisplay hook receives an assistant message in batches of newly completed lines, and `delta` holds the new text. In interactive Claude Code runs, when a message ends on a newline, the final batch arrives with an empty `delta`. A script that skips empty input misses that call.

Use the `final` field as the end-of-message signal rather than a non-empty `delta`. It is `true` on the message's last batch, and each message has exactly one such batch. Check `final` before deciding that a call has nothing to do.